**Which API surface exposes browser use?**

*I thought every Anthropic tool worked on every Claude model and in every API, hosted agents included. Not so for the browser one?*

Correct, it's narrower. The browser use tool (`browser_toolset_20260801`) is offered through the Messages API, at `/v1/messages`, and only on select models; Claude Opus 5.5, Claude Sonnet 5 and Claude Haiku 5.5 are examples. Claude Managed Agents does not offer it. The model list also varies by platform, so confirm your model on the platform you use. If you send the toolset with a `model` that doesn't support it, the API returns an `invalid_request_error` before Claude runs. Your own application operates the browser and executes each call.